Before approving a change, a repository maintainer wants to know at a glance which folders are new and which files are involved. In plans made with the html-plan plugin from anthropics/claude-plugins-community, the `doc-tree` block answers that: it shows which files exist as an indented tree written in plain text. The blocks reference lists it among the blocks to use only when no main block fits.

```html
<doc-tree caption="One new folder.">
<script type="text/plain">
server/src/
  + scheduled/     # all new
  ~ mail/send.ts   # called, not changed
</script>
</doc-tree>
```

Indentation places `scheduled/` and `mail/send.ts` under `server/src/`. A `+` at the start of an entry marks it as new and a `~` marks it as changed, following the convention used across html-plan's line-based blocks. Anything after `#` is a note about that entry.